**Q: How long should a tool's description be for Claude on Amazon Bedrock? I've been writing one-liners like "Gets the weather."**

A: A single line is shorter than recommended. Aim for 3-4 sentences in the tool description, which is the `description` field that sits next to `name` in the `toolSpec`. Cover three points:

- what the tool does
- when to use it
- what it returns

For a `get_weather` tool, that means explaining the tool's purpose, saying when it is the right one to use, and stating that it returns temperature, conditions and humidity. The description helps Claude understand when to use the tool. The individual properties in `inputSchema` need very detailed descriptions of their own as well.